New hires at Amara's studio keep asking which account type to pick when they first open Claude Code, and her onboarding note saying "choose the first one" is not working.

The `forceLoginMethod` setting restricts which kind of account people can log in with. It takes one of three strings: `"claudeai"` for claude.ai sign-in, `"console"` for Claude Console sign-in, or `"gateway"`, which sends people to a cloud gateway in place of a first-party login.

```json
{
  "forceLoginMethod": "claudeai"
}
```

Left unset, the default, developers choose a method themselves. The key works in any settings file (user, project, local or managed), with one exception: Claude Code honors `"gateway"` only from the same sources as `forceLoginGatewayUrl`, the key that sets the gateway address. Amara should note that the terminal's interactive login screen can pre-select the method without enforcing it.